# Worked example: moving a provider block from the Claude API to Amazon Bedrock

A developer has this Anthropic Terraform provider block for the Claude API, pinned to a profile from `ant auth login --profile research`:

```hcl
provider "anthropic" {
  organization_id = var.research_organization_id
  profile         = "research"
}
```

She now wants a configuration for Claude Managed Agents on Amazon Bedrock.

**Step 1: select the platform.** She adds `platform = "bedrock"`. The value `"aws"` would select a different product, Claude Platform on AWS.

**Step 2: drop what doesn't carry over.** Five arguments aren't available on Bedrock: `organization_id`, `profile`, `api_key`, `auth_token` and `base_url`. Both lines of her original block are on that list, so both go.

**Step 3: add the AWS arguments.** She sets `aws_account_id` to her account and `aws_region` to a region where Claude Managed Agents is available. She wants the `default` Amazon Bedrock project, so she omits `workspace_id`, which defaults to that value:

```hcl
provider "anthropic" {
  platform       = "bedrock"
  aws_region     = "us-east-1"
  aws_account_id = "123456789012"
}
```

**Step 4: check the credentials.** The block sets no `aws_profile`, so the provider signs requests using the default AWS credential provider chain. Those credentials must belong to account `123456789012`, or the provider stops. Had she needed a specific AWS profile, she would have named it in `aws_profile`.

**Step 5: clean the shell.** Her shell exports an Amazon Bedrock API key, which Claude Managed Agents doesn't accept. The provider stops while the variable is set, so she removes it before planning:

```bash
unset AWS_BEARER_TOKEN_BEDROCK
```